**Optional values sent in headers when deleting a batch**

A Claude API request that deletes a finished Message Batch can carry a version string, a list of beta values and a workspace ID in its headers. All three are marked optional for the Delete a Message Batch endpoint in the beta API reference. The version string, such as `2026-10-21`, goes in `anthropic-version`. The array of AnthropicBeta values goes in `anthropic-beta`. The workspace ID, also a string, goes in `anthropic-workspace-id`.